An escape room's game master software has two screens. On the first, a player's message must trigger some in-room action, such as a light cue, a sound or a door release, whichever suits. On the second, pressing a button must always log a hint. A plain chat reply is useless on either screen.

Forced tool use on the Claude Messages API makes Claude call a tool even when it could answer directly. It has two `tool_choice` types, which differ in who selects the tool. With `{"type": "any"}` Claude picks, which suits the first screen. With `{"type": "tool", "name": "log_hint"}` the developer names it, which suits the second.

Both work on Claude Opus 5, though not with manual extended thinking (`thinking: {type: "enabled"}`). Claude Fable 5.2 and 5.1, Mythos 5.2 and 5.1, Opus 5.6 and 5.5, and Sonnet 5.6 and 5.5 return a 400 error.